Each Friday, Claude runs a scheduled task in a marina operator's dredging-project Slack channel, and it has published several artifacts from there. With dredging done, the developer is asked whether those jobs need cancelling one by one and what happens to the published work.

Removing the channel from Claude Tag covers both. It deletes the channel's routines, which are its scheduled tasks, and the artifacts published from the channel. Two kinds of artifact can remain: those that a person now owns, and those published before the channel got its current ID. An artifact that the harbor manager has taken ownership of may therefore still exist afterward. Removal is irreversible, so the developer should confirm that nobody relies on the routines. The Claude Tag API is in beta and restricted to Claude Enterprise organizations.